`vertex` and `googlecloud` are separate Google Cloud packages in the Anthropic Go SDK. The `vertex` package serves Claude Models on Google Cloud (Google managed) through `vertex.WithGoogleAuth(ctx, region, projectID)` or `vertex.WithCredentials(ctx, region, projectID, creds)`. The `googlecloud` package serves Claude Models on Google Cloud (Anthropic managed) through `googlecloud.NewClient(ctx, cfg)`, and that client is in beta.

```go
// Google managed
import "github.com/anthropics/anthropic-sdk-go/v2/vertex"

// Anthropic managed (beta client)
import "github.com/anthropics/anthropic-sdk-go/v2/googlecloud"
```